Anthropic's Compliance API, available on Enterprise plans, is one of two routes that Anthropic's guide "The AI investment firm" gives for keeping records of AI use. The other route is the firm's own cloud logging. With either one, the investment firm captures prompts and responses in its compliance archive.